A platform engineer is winding down a pilot of automated pull request agents on GitHub. His plan is to disable the reviewer first, since it posts the most comments, and deal with the rest next week.

With Claude Ship, on Team or Enterprise plans, that sequence can leave charges running. Claude Approvals, the public beta agent that applies an approval policy, can start billed reviews even where Code Review is off. The order to follow is:

1. Turn off Claude Approvals.
2. Turn off PR Steward, the public beta agent that pushes fixes.
3. Turn off Code Review.

Switching off usage credits is not a substitute, because an agent that is on keeps running and billing. Once all three are off, the `/ship` and `/steward` commands remain on and need their own shutdown step.